**Q: I tried appending a beta's name to `anthropic-version`, since both seem to be about API versions. Is that where it belongs in a direct call to Claude's Messages endpoint?**

No. The API version and the beta name travel in separate headers. `anthropic-version` holds `2026-10-21`, and the beta name goes in `anthropic-beta`. A raw Claude API request with a beta enabled starts like this:

```http
POST /v1/messages
Authorization: Bearer YOUR_API_KEY
anthropic-version: 2026-10-21
anthropic-beta: BETA_FEATURE_NAME
content-type: application/json
```

That makes four headers: your API key as a bearer token, the version, the beta name and the JSON content type. Swap `BETA_FEATURE_NAME` for the name exactly as the feature's documentation gives it, for example `context-management-2025-06-27` for context editing. An invalid name, or a beta that your organization can't access, produces a `400` error.